**Test this connection** is a control in the in-app configuration window for Claude Desktop on 3P. Clicking it for a managed MCP server, meaning a connector that an administrator deploys to users' devices, shows either the server's tools or the error that the server returns. A second check follows once the configuration is saved or deployed: the administrator confirms in Claude Desktop that the server connects.